`betas` is an optional argument, typed List of String, on the `anthropic_beta_agent` data source of the Anthropic Terraform provider, which reads a Claude Managed Agents agent. Its values are sent in the `anthropic-beta` header. They add to what is already there: `managed-agents-2026-04-01` is always sent, and the provider's own `betas` are sent as well.

```hcl
data "anthropic_beta_agent" "example" {
  agent_id = var.agent_id
  betas    = var.extra_betas
}
```